**Seed documents in the legal-clinic plugin's setup interview**

The legal-clinic plugin in Anthropic's anthropics/claude-for-legal repository is built for law school clinics, where students supervised by professors provide free legal services. Its `cold-start-interview` skill is the supervising professor's one-time setup. Part 4 of that interview, budgeted at 3-4 minutes, collects seed documents: the clinic's own materials, which other skills in the plugin later draw on. The skill has Claude ask for three things, as many as the professor has.

The first is the clinic handbook or procedures doc, meaning whatever students receive on day one. It yields clinic procedures, case management conventions, student expectations and ethical reminders. The `/ramp` onboarding command teaches this material, so that students get a guided walkthrough instead of a PDF they skim.

Second come filing guides and local court rules: anything that tells students how to format a caption, where to file, or what the local judge wants. Claude is to extract caption format, service requirements and quirks of local motion practice. The `/draft` command applies them, with the aim of making first drafts jurisdictionally correct from the start.

The third request covers the intake form and, if one exists, a scrubbed example case file. The form contributes fields specific to each practice area and becomes the backbone of `/client-intake`. When a clinic keeps separate forms per practice area, such as one for immigration and another for housing, the skill instructs Claude to take all of them. The example file has a different job: it shows what a well-documented case looks like in that particular clinic.